**Scope of Manual calculation in Excel**

Manual calculation, set through Formulas, Calculation Options, Manual to pause recalculation during large Claude for M365 formula changes, reaches further on one platform than the other. In Excel on the desktop it applies to every open workbook. In Excel on the web it applies only to the current workbook. One more behavior to expect is that saving in Manual mode can recalculate the workbook.